Forgetting to copy a workspace's ID at creation time is recoverable, because two consoles display it. The Claude Console is one. The other is the AWS Console, which prompted you to create the workspace once your Anthropic organization setup was finished. Look for a value made of `wrkspc_` plus an alphanumeric identifier. On the AWS side it is listed under **Workspaces**, which shares a sidebar with **Home**, **API keys**, and **Quickstart** on the Claude Platform on AWS service page.